**Q: With CMEK enabled, is the whole Security posture attestation encrypted with our key?**

Only the comment is. With customer-managed encryption keys (CMEK), Anthropic handles the two parts of an attestation from the claude.ai Security posture page differently:

- **Comment** (the written answer saved with the attestation): stored and encrypted with your organization's key.
- **Fields** (the control, the value, the dates, the attesting account, and sometimes a copied control value): stored, but not encrypted with your key.

Timing adds one exception for comments. Your key might not be in effect right after setup, and any comment saved before it takes effect remains under Anthropic's key.